**How many results does a broken click-type-key sequence produce?**

Three. Picture one turn from the browser use tool on the Claude API containing `left_click`, then `type`, then `key`, where the click targets a stale element reference. The click is answered with its own stale-reference error. The two later calls aren't run, and a single shared notice doesn't cover them: `type` and `key` are each answered by a `tool_result` that sets `is_error: true` and echoes `"toolset_name": "browser"`. The content of those two results is `Not executed: an earlier action in this turn failed.`